# Glossary: terms for async tool calls on the Claude API

These terms apply to models that support async tools, the feature that lets an application answer a slow custom tool call immediately and deliver its output afterward.

**Running result.** A `tool_result` with `"status": "running"`. The first one for a call should be short, say that the work is still running, and hold no text from sources outside your control. Content that sounds like a final outcome can lead Claude to treat the call as finished.

**Late result.** A later `tool_result` for the same call. The work's output belongs here.

**Wait tool.** The entry in `tools` that lets Claude wait for a result. A custom tool called `wait` doesn't count, can't sit beside it, and needs another name.

```json
{ "type": "wait_20261101", "name": "wait", "max_wait_seconds": 600 }
```

**Wait call.** A `tool_use` block named `wait`, in a response whose `stop_reason` is `tool_use`. Its answer is an ordinary `tool_result` in the next `user` message, alongside any late results. A running result isn't allowed as the answer.

**Holding.** Leaving a wait call unanswered until a running call has a result to send, the user sends a message, or the time limit passes, whichever happens first. Don't hold when no call is running, since no result can arrive, or when the response also calls another tool.

**Time limit.** The smaller of `max_wait_seconds` and the optional `timeout_seconds` in Claude's input. The API tells Claude the first value and doesn't act on the second, so the application applies the limit. If both are absent, no limit exists, so consider setting your own. The limit covers a single wait, and Claude can call `wait` again. Giving up on a call that never finishes means ending the call. A wait longer than the cache's lifetime loses the cache.